The editor for a freight-tracking dashboard shows `response.parsed_output` as `unknown`, and the developer can't see why. His code uses the Claude TypeScript SDK to extract shipment details, with a schema imported from a file.

That typing is expected. With structured outputs, where the Claude API returns JSON conforming to a supplied schema, the helper `jsonSchemaOutputFormat()` types `parsed_output` as `unknown` for an imported or generated schema. Declaring the schema with `as const` lets TypeScript infer the type automatically:

```typescript
import { jsonSchemaOutputFormat } from "@anthropic-ai/sdk/helpers/json-schema";

const client = new Anthropic();

const response = await client.messages.parse({
  model: "claude-opus-5-6",
  max_tokens: 1024,
  messages: [{ role: "user", content: "Extract: Northline says the pallet is late." }],
  output_config: {
    format: jsonSchemaOutputFormat({
      type: "object",
      properties: {
        carrier: { type: "string" },
        delayed: { type: "boolean" }
      },
      required: ["carrier", "delayed"],
      additionalProperties: false
    } as const)
  }
});
```

Here `response.parsed_output` is typed as `{ carrier: string; delayed: boolean } | null`, so he handles the `null` case before reading fields.